**Two named detection and blocking services**

Rafael, a backend developer, maintains a forum with an assistant built on Anthropic's API. Users share images and links, and he needs to catch abusive material that is already known, material that is new, and harmful web addresses.

Anthropic's child safety guidance for developers names two options. Thorn's Safer, a widely deployed service, provides hash-matching against known child sexual abuse material (CSAM), plus classifiers for novel material and grooming signals. That addresses Rafael's first two needs. The Internet Watch Foundation (IWF) offers a suite of services for detecting, blocking and responding to CSAM, including hash lists and a URL blocklist, which speaks to the links. IWF offers these services to its member companies.

Both are examples among several providers. Anthropic does not require either one, and mentioning them is not an endorsement by Anthropic.